**Q: My business pulse came back with no Watch List today and no error message. What might have happened?**

Check the appendix for the note "Gmail unavailable." The business-pulse skill in Anthropic's small-business plugin describes Gmail authentication as "intermittently flaky," and it includes a fallback for that case. If the Gmail call errors, the skill tells Claude to skip the Watch List section silently and to record "Gmail unavailable" in the appendix. It specifically instructs Claude not to surface an error in the middle of the pulse, so the missing section and the appendix note are the signs that the Gmail call failed.